The maintainer of a small open-source library keeps hearing that AI models find security bugs at scale, and he wonders how many of those findings ever turn into fixes. Anthropic published a count in Michael Moore's December 18, 2026 post "Seven security projects for defenders to start now." As of December 5, 2026, Claude models had surfaced 60,727 candidate vulnerabilities in open-source software. Anthropic had reported 5,279 of them to maintainers, and 1,424 had been patched. The numbers fall at each stage after discovery. Anthropic said that in Project Glasswing, progress was limited by how quickly vulnerabilities could be verified, disclosed, and patched. The post described this as the same pressure that appears in Verizon's Data Breach Investigations Report, where the median time to fully resolve known exploited vulnerabilities rose from 32 days to 43.